**Q: How do I tell Claude Code on Windows to use one particular Git install?**

Set the `CLAUDE_CODE_GIT_BASH_PATH` environment variable in your settings.json file. First locate Git from PowerShell:

```powershell
where.exe git
```

Take the installation that this reports and use the path of its `bin\bash.exe` as the value, inside the `env` object:

```json
{
  "env": {
    "CLAUDE_CODE_GIT_BASH_PATH": "C:\\Program Files\\Git\\bin\\bash.exe"
  }
}
```

Replace the example path with your own. Don't use the `git-bash.exe` launcher, because Claude Code accepts only a file named `bash.exe`, `sh.exe`, `bash`, or `sh` and ignores the variable otherwise.